Jonas, a support engineer, typed the wrong server address when he first set up a Claude Code plugin last week. His plan is to uninstall the plugin and install it again, hoping the form that asked for the address comes back.

Reinstalling isn't needed. That form is the plugin's configuration dialog, which collects the options the plugin declares under `userConfig` in its manifest, and a Claude Code user can open it at any time from a session:

```
/plugin configure <plugin>@<marketplace>
```

For a plugin named `my-plugin` from a marketplace named `my-marketplace`, Jonas runs:

```
/plugin configure my-plugin@my-marketplace
```

It is the same dialog that can appear when a plugin is installed or enabled, with each option's title as its label and its description beneath.